# True or False: A Python Team Adopts Claude Computer Use

A team with an older Python integration plans to upgrade the Anthropic Python SDK and adopt the newer Claude toolsets for controlling a computer or a browser. Five claims came up in planning.

**"SDK v1.0 will install on our Python 3.9 image."** False. Version 1.0, released on August 20, 2026, required Python 3.10 or later.

**"We can keep passing `temperature` to Messages methods in v1.0."** False. That version removed `temperature`, `top_p`, and `top_k` from Messages methods. It also removed the legacy Text Completions API and the tool runner's client-side `compaction_control`.

**"Our `DefaultHttpxClient` setup survives the upgrade."** True. The HTTP layer moved from `httpx` to `httpx2`, a maintained and API-compatible fork, but those helpers were unchanged. Custom `http_client`, `Timeout`, and transport objects are different, because they must be built from `httpx2`.

**"Our test mocks need no attention."** False if the mocking library patches `httpx`. The same applies to tracing libraries. Such an application calls `httpx2.alias_httpx()` at startup.

**"Claude Opus 4.8 can use the new toolsets, including on Google Cloud."** True. The computer use toolset (`computer_toolset_20260801`) and the browser use toolset (`browser_toolset_20260801`) became available on the Claude API on August 19, 2026, for Claude Opus 4.8, Claude Fable 5, Claude Mythos 5, Claude Opus 5, and Claude Sonnet 5. One day later, on August 20, 2026, Google Cloud offered them for the same five models, with `tools` entries identical to those used on the Claude API.